Agent Proxy signs Claude Tag's AWS requests with the credentials of a federated role. After a successful sign-in, it fails to sign a request for one of four causes: a hostname with no usable region, a public AWS page, a large request to a service other than S3 with no content hash, or an S3 upload with signed chunks. The rest of the `injection failed` reason, returned with HTTP 502, says which cause applies.